**Briefing: Webflow on the Claude Marketplace**

*What it is.* Webflow is a platform for building, managing, and optimizing high-performing websites and digital experiences. The Claude Marketplace categorizes it as an "Agentic Web Marketing Platform" that is powered by Claude, and its built-in tools are meant for marketers, designers, developers, and agents.

*Conversion.* Three capabilities relate to turning site traffic into leads: built-in analytics, conversion optimization, and visibility into Answer Engine Optimization, abbreviated AEO. Webflow's listing on the marketplace states that these tell users which pages to fix in order to turn more visitors into leads.

*New markets.* Localization, the work of adapting a site for a region, is handled in a single workflow that covers design, translation, and SEO (search engine optimization). The result claimed in the listing is that a regional launch goes live without each site having to be rebuilt.

*Purchasing.* Webflow can be bought through the Claude Marketplace, where its page carries a "Request to buy" option. An organization that already has an Anthropic commitment can apply that commitment to the Webflow purchase. This condition is worth confirming early, since applying a commitment is open only to organizations that hold one. The listing invites organizations to get in contact to find the right path for their situation.

*Whose claims these are.* The outcomes given above, namely knowing which pages to fix and launching regionally without rebuilds, are statements made in Webflow's marketplace listing.